**Q: What are `/teleport`, `/remote-env` and `/plan` in Claude Code? Can anyone use them?**

All three are slash commands that arrived in Claude Code 2.1.0. The changelog says `/teleport` and `/remote-env` were added for claude.ai subscribers, and together they allow those subscribers to resume and configure remote sessions. The `/plan` command does a different job: it is a shortcut that enables plan mode directly from the prompt. The claude.ai subscriber condition is attached to the two remote-session commands, and the changelog's entry for `/plan` carries no such condition.